Skill use is counted in different units depending on the product: chat is measured in conversations, while Claude Code and Cowork are measured in sessions. The field names in the Claude API's Get Skill Usage endpoint (`GET /v1/organizations/analytics/skills`, for Claude Enterprise organizations holding a `read:analytics` key) follow that split. Within a row, the three paths are:

```
chat_metrics.distinct_conversation_skill_used_count
claude_code_metrics.distinct_session_skill_used_count
cowork_metrics.distinct_session_skill_used_count
```

The conversation figure is therefore under `chat_metrics`, and the session figures are under `claude_code_metrics` and `cowork_metrics`.